**What spend data does the Claude apps gateway actually store, and do I need my own cleanup job?**

The gateway keeps six spend-related tables: `spend`, `spend_limits`, `admin_audit`, `principal_emails`, `principal_groups`, and `pooled_spend`. An hourly sweep enforces their retention windows, so aging out is handled for you. By default, `spend` and `pooled_spend` keep 13 months, `admin_audit` keeps 365 days, and the two `principal_` tables, which contain PII, keep 90 days. The exception is `spend_limits`, whose caps and pooled budgets remain until someone deletes them via the API. Two tables depend on the gateway version: `pooled_spend` exists from v2.1.316 and `principal_groups` from v2.1.317.